A new support engineer at a software agency is sorting the Claude Code complaints that teammates post in chat. One came from launching `claude` in a shell, another from typing a slash command, and a third appeared right after someone ran `/tui`. He assumes these need three separate categories.

Claude Code's error reference groups all of them as command-line errors. That group has four origins:

* the `claude` command line and its subcommands
* a command name that the user submits at the prompt
* commands such as `/security-review`, which gather context by running shell commands before their prompt runs
* `/tui`, which relaunches the CLI

So a failure raised while `/security-review` is collecting context, or while `/tui` is relaunching Claude Code, is worth looking up among command-line errors even though it surfaced inside a session.